To make sessions on a self-hosted Claude Managed Agents server keep less of each MCP tool result, lower the per-result byte cap. It starts at `8388608` bytes (8 MiB) and can go down to `1024`. Bytes past the cap are dropped by the server. Going the other way has a ceiling: a response larger than 8 MiB is refused even when the cap is higher. The cap is `mcp.max_result_bytes`, or `CMA_MCP__MAX_RESULT_BYTES` as an environment variable.